**Changing message bubbles and font in Claude Code Desktop without a hook**

An author of a Claude Code mod who wants different bubbles or a different font for messages might start on a `ui.render` hook, the code that returns what to draw at a place in the interface. In the Desktop app, those two changes don't require one. The look of the bubbles and the message font can be set by styling the messages with a theme.